**Exercise set: reading a Claude Managed Agents stream loop in Python**

Study this Python SDK code, which talks to an existing Claude Managed Agents session (beta) through `client`, then answer the questions.

```python
with client.beta.sessions.events.stream(session.id) as stream:
    client.beta.sessions.events.send(
        session.id,
        events=[
            {
                "type": "user.message",
                "content": [{"type": "text", "text": "Explain the build script"}],
            },
        ],
    )

    for event in stream:
        match event.type:
            case "agent.message":
                for block in event.content:
                    if block.type == "text":
                        print(block.text, end="")
            case "session.status_idle":
                break
            case "session.error":
                error_message = event.error.message if event.error else "unknown"
                print(f"\n[Error: {error_message}]")
                break
```

**1. Which event does the application send, and what else could it send?**
It sends `user.message`, a member of the `user.*` group that starts sessions and steers them as they progress. The other kind of event an application sends is `system.message`, which appends system-level context.

**2. What pattern do the four type strings share?**
`user.message`, `agent.message`, `session.status_idle` and `session.error` all follow `{domain}.{action}`. The part before the dot is the domain, and the part after it is the action.

**3. In what order do the three main operations run?**
The stream opens, the message is sent inside the `with` block, and the `for` loop then consumes events.

**4. What gets printed from an agent reply?**
For each `agent.message`, the loop walks `event.content` and prints `block.text` for blocks whose type is `text`.

**5. How does the code learn about a failure?**
The session signals errors with a `session.error` event. The conditional expression reads `event.error.message` when `event.error` is present and falls back to `"unknown"` otherwise.

**6. What ends the loop?**
Either `session.status_idle` or `session.error` triggers a `break`.